The digest of the MCP Security Interest Group is a summary that the group publishes every month. MCP stands for Model Context Protocol. Each digest covers three things: the items that the group has routed to their owning groups, the topics that remain open, and advisories. It appears on the same monthly rhythm as the group's forum call.